A freelance translator who relies heavily on Claude sees a news story citing Anthropic's findings on how people use AI. He wonders whether one of those published trends could really be just him.

Anthropic may share aggregate, privacy-preserving insights about how its AI systems are being used with external audiences or with the public, so such findings can leave the company. The protection comes from Clio, Anthropic's system for this kind of analysis. Clio implements aggregation thresholds that require each insight to represent a meaningful diversity of users and inputs. An insight drawn from one translator's habits alone would not meet that requirement, which is how the thresholds guard against identifying an individual's specific usage patterns.

What the translator read about, if it came from Clio's aggregate analysis, describes a pattern spanning varied users and varied inputs.